An undecodable `page` value draws the same reply from both paginated local session endpoints of the Claude Platform Compliance API, `GET /v1/compliance/apps/sessions/local` (the list) and `GET /v1/compliance/apps/sessions/local/{session_id}/messages`. That reply is a 400 `invalid_request_error`:

```text
The page parameter is not a valid cursor for this request.
```

Values that trigger it include a token truncated or altered after it was stored, a token that a different endpoint issued, and a token issued under a different parent organization.